**Q: How does claude-md-improver locate the files it audits?**

Discovery, the first phase of the claude-md-improver skill in the CLAUDE.md Management plugin (anthropics/claude-plugins-official), finds the repository's CLAUDE.md files with one shell command:

```bash
find . -name "CLAUDE.md" -o -name ".claude.md" -o -name ".claude.local.md" 2>/dev/null | head -50
```

The search starts from the current directory and matches three file names: `CLAUDE.md`, `.claude.md` and `.claude.local.md`. Error messages are discarded by `2>/dev/null`, and `head -50` limits the output to the first 50 lines. These files hold project context for Claude Code, and the skill's next phase, Quality Assessment, evaluates each one against its quality criteria.